Blocking out a full day, a developer at a tile manufacturer prepares to redo the whole gateway setup from the top. All he needs is fresh versions of the custom containers that let Claude reach the kiln-scheduling server through the factory's outbound gateway.

The job is smaller than that. His containers are MCP tunnel stack images for Claude Enterprise, built to trust a forward proxy's certificate authority (CA). To refresh them, repeat only the five steps in "Add the forward proxy's CA to the images." Pinning the digests counts as part of those steps, so don't stop after the build.

The refresh comes up at three times: before each upgrade, built on the new release because an upgrade keeps pinned digests; before the forward proxy's CA changes, with both certificates in `forward-proxy-ca.crt`; and after it changes, with only the new certificate.